`Task<ModelListPage>` is the return type of `client.Models.List()` in the Anthropic C# SDK for the Claude API. The task is not async-enumerable, so it can't be the target of `await foreach`. Awaiting it produces a page object, which can be read in two ways: `Items` holds the models on that one page, and `Paginate()` goes through every page.

```csharp
using System;
using Anthropic;

AnthropicClient client = new();

var page = await client.Models.List();

// This page only
foreach (var m in page.Items) { Console.WriteLine(m); }

// All pages
await foreach (var m in page.Paginate()) { Console.WriteLine(m); }
```